**Q: Our incident channel was attached to a Claude Tag on-call setup before anyone used Claude in it. Which reply mode does it get?**

It can start at `always_awake`. This applies when the Slack channel stores no reply mode, so `reply_mode` is `null` in its Claude Tag API JSON, and a person attached it to an on-call setup before Claude's first use. That person can pick another mode.

Under `always_awake` (**Always awake** in claude.ai), Claude acts as under `automatic`, reading the channel and replying when it can help, but it doesn't stop reading the channel on its own. Without that on-call attachment or a mode chosen in Slack, Claude uses `automatic`. The Claude Tag API is in beta for Claude Enterprise organizations only.